Kubernetes permits a connection whenever at least one NetworkPolicy allows it, so an extra, stricter policy cannot take away access that another grants. This matters for self-hosted Claude Managed Agents sandboxes on EKS or any other non-GKE cluster: whatever `cma-sandbox-internet` opens stays open regardless of policies the operator writes. Switching modes is no option either, as outside GKE the `cma-sandboxes` Helm chart has the single egress mode `publicInternet`.